"Is this now digitally signed?" asks a freelance translator, looking at his name at the foot of a client agreement. He had Claude place it there using the PDF Viewer plugin from the anthropics/knowledge-work-plugins repository on GitHub.

The answer is no. The plugin's `view-pdf` skill, which holds Claude's instructions for the interactive viewer, carries this disclaimer: "This places a visual signature image. It is **not** a certified or cryptographic digital signature."

The mechanism explains the limit. Claude signs by calling the `interact` tool with `add_annotations` and `type: "image"`, the annotation type that is also used for initials and logos. A picture of the signature lands at chosen coordinates on the page. If the translator's client asks for a certified digital signature, this skill does not produce one, since it lists certified signatures as out of scope and does image stamping only.